An expense helper for touring musicians already runs a Claude tool loop with a custom mileage calculator. The band wants it to look up toll prices on websites too, and the developer wonders whether that needs a second loop.

It doesn't. The browser use tool runs inside the standard agent loop, with `{"type": "browser_toolset_20260801"}` added to `tools`. What changes is the step that processes calls. A browser-only version skips blocks whose `toolset_name` isn't `"browser"`; once other tools are declared, those blocks must go to their own handlers. In Python, with both helper functions belonging to the app and each building a `tool_result`:

```python
results = []
for block in response.content:
    if block.type != "tool_use":
        continue
    if block.toolset_name == "browser":
        results.append(run_browser_member(block))
    else:
        results.append(run_other_tool(block))
```

The browser side still runs calls in order, stops executing after the first failure, and answers every call.